A workforce development officer keeps hearing that automation saves companies money, and she wants a case that says where the money went afterward.

Lyft has given its answer in Anthropic's case study on its use of Claude for customer support. The company saved millions of dollars and put the funds back into its support agents. Elyse Hovanesian, Lyft's Product Lead for AI in Support, said: "Through using Claude, we've saved millions, which we have reinvested in upskilling our customer support agents." Upskilling means training existing staff in new abilities. Hovanesian added: "We've empowered our agents to focus on those more complex issues that really require human care." Claude powers the AI assistant that handles support interactions for Lyft's riders and drivers, and cases needing human judgment go to the agents.